# Four mistaken assumptions about the Anthropic Terraform provider on AWS

The provider reaches two AWS-based platforms: Claude Platform on AWS (`platform = "aws"`) and Claude Managed Agents on Amazon Bedrock (`platform = "bedrock"`). These beliefs about them are wrong.

**"My Bedrock API key will authenticate Terraform too."** Claude Managed Agents doesn't accept an Amazon Bedrock API key. With `platform = "bedrock"`, merely having `AWS_BEARER_TOKEN_BEDROCK` set makes the provider stop. Unset the variable, and the provider signs its requests with AWS credentials.

**"I can pin a Bedrock block to an `ant auth login` profile."** The `profile` argument isn't available on Bedrock, and neither are `organization_id`, `api_key`, `auth_token` or `base_url`. To select a particular set of AWS credentials by name, use `aws_profile`.

**"One configuration can create a workspace on Claude Platform on AWS and then work inside it."** The job takes two. In the first, apply the `anthropic_workspace` resource, which places the new workspace in the `aws_region` of that configuration's provider block. In the second, write the resulting ID into the provider block as `workspace_id`.

**"`Cannot tell whether the resource exists` means I should drop the resource from state."** This Bedrock error doesn't say that the resource was deleted. Look at `aws_region` and at `workspace_id`, which on Bedrock names the Amazon Bedrock project, and then repeat the command. Reach for `terraform state rm` only once you know that the resource is gone.